The cim-builder skill in Anthropic's Investment Banking plugin gives Claude instructions on confidentiality and review for a Confidential Information Memorandum (CIM). The document should include a disclaimer page, and sensitive customer data should be anonymized unless the seller approves otherwise. The skill also says to work with legal on the confidentiality disclaimer and any regulatory disclosures, and to get management to review the CIM for factual accuracy before it is distributed.